# Worked example: charting a 42-page onboarding playbook with Claude

An enterprise software team has a 42-page implementation playbook and wants to know how customer volume spreads across its onboarding paths.

**Input.** The team uploads the playbook to Claude as a PDF. That procedure file is the required context, since Claude derives the structure, decision points and flow logic from it.

**Prompt.** Besides describing the goal, the team states the diagram type and design. It asks for a Sankey flow diagram, a chart of flowing bands sized by volume, with organic curved paths, bold professional typography and a natural color palette. It also requests interactive zoom and pan with smooth Bezier curves, and Tufte-level information design.

**Result.** Claude returns an interactive diagram with four bands:

| Path | Color | Share | Band |
|---|---|---|---|
| Primary | sage green | 62% | Widest, the most common route |
| Alternative | terracotta | 23% | Medium, for data prep |
| Enhanced | plum | 12% | Narrower, for premium service |
| Exit | red | 3% | Thin, where customers drop off |

Because width tracks volume, the dominance of the primary path is visible immediately. Clicking a phase card brings up that phase's overview and qualification criteria, its activities and deliverables, its common issues and success factors, and its timeline and resource requirements.

**Follow-up.** To share the diagram, the team uses the Mermaid Chart connector, which lets Claude produce an editable version, a shareable link and portable code:

```
Can you convert this artifact flowchart to Mermaid.js format using the
Mermaid Chart connector? I'd like an editable playground link to share
with my team and the raw Mermaid code so we can embed it in our docs or
export to other platforms.
```